**Q: Upgraded the CLI and SDK, and my Claude telemetry destination calls under `beta` still run. So I'm still getting beta behavior?**

No. In upgraded SDK and CLI versions, the methods under `beta` remain, but they don't send `anthropic-beta: telemetry-destinations-2026-08-11`. Without that header, responses contain only the new field names, such as `delivery_health.traces.last_error`. Move the calls out of `beta`. In the Python SDK, creating a destination (an OTLP endpoint that receives your spans) uses `client.organization.telemetry_destinations.create`.

The header itself hasn't stopped working. Any request that sends it, including those from SDK and CLI versions released during the beta, keeps working and gets the beta's field names back. To migrate such a request, remove the header and read the new names.